The cloudflared service in the Compose file for an Anthropic MCP tunnel, as written by `/create-docker-mcp-tunnel`, has two settings that connect it to the rest of the stack. `network_mode: "service:mcp-proxy"` shares the network namespace of the mcp-proxy container, so `localhost:8080` reaches the proxy. `TUNNEL_TOKEN`, the secret that authenticates the outbound tunnel connection, is listed under `environment` without a value, which passes it through from the `.env` file.

```yaml
    environment:
      - TUNNEL_TOKEN
    network_mode: "service:mcp-proxy"
```